**Create Invite and List Invites (Claude API)**

Create Invite is a Claude API Organization endpoint that invites a user to join the organization by email. List Invites, another endpoint in the same group, lists the organization's invites. The two sit on one path, with `POST` creating an invite and `GET` listing them:

```
POST /v1/organizations/invites
GET  /v1/organizations/invites
```